To sign a Claude Enterprise member out of Claude by API, an administrator sends a request that carries the beta header `admin-user-sign-out-2026-10-08`. That header is required while the endpoint is in beta. The request itself is a POST to the member's sign_out path in the Admin API:

```
POST /v1/organizations/users/{user_id}/sign_out
```

Anthropic announced this call for Claude Enterprise organizations on Nov 5, 2026.